**`example.com`, `*.example.com` and `*` as Claude Tag hosts**

`example.com`, `*.example.com` and `*` show the three forms accepted in `hosts`, the host list of a domain entry (allow or block rule) in a Claude Tag Bundle. The first matches that host only. The second matches every host under `example.com` at any depth, but not `example.com` itself. The third matches every host and can be used only in an allow entry that has no other host. None may include a scheme, port or path. The Claude Tag API is beta and limited to Claude Enterprise organizations.